A QA engineer, Sofia, has drafted a test for a subscription-cancellation request. It passes if the cancellations specialist was invoked. She wonders whether the test will still mean anything after the team restructures the agent.

It will not, according to the Baseline step of Anthropic's single-agent-loop-kit. The step says the shared eval should grade the outcome, not the path. The outcome is what changed in the systems and what the user was told. The path is which agent or tool ran. The reason given is that "Path checks break the moment the design changes." Once the cancellations subagent becomes a skill in the main agent, Sofia's check would fail even on a correct cancellation.

Her test should instead check that the test account's subscription was cancelled and that the user was told so.